A designer reviewing a restaurant booking site on her phone sees something off about the sign-in screen and wants Claude Code to fix it. Her first instinct is to write that the button looks wrong.

For user interface issues, Anthropic's guide "How to scale agentic coding across your engineering organization" recommends taking screenshots and describing precisely what is wrong, since vague descriptions give the AI too little to help effectively. Its contrast is "the login button extends 20 pixels beyond the container border on mobile screens" rather than "the button looks weird."

The guide also advises stating expected versus actual behavior clearly, and gives this model:

```
Expected: API returns 200 status with user data. Actual: Returns 401 with 'invalid token' message.
```

The designer would attach her screenshot, name the element and the screen type, and say what she expected to see compared with what appears.